A salesperson researching prospects looks up an established manufacturer and finds its revenue listed as `0.0`. He wonders whether to drop it from his list as a company that earns nothing.

The "Absent is not zero" file in Anthropic's Small Business plugin for Claude treats this as a trap. It says zero and absent are different facts, and that most APIs conflate them. For a revenue of `0.0`, an empty date or a `null` count, the plugin's skills are told to decide which reading is plausible. The file's reasoning is that a company with no revenue is rare, while a data provider with no figure is common.

When zero is implausible, the skill should read the value as unknown and say unknown. For this manufacturer, that means reporting that no revenue figure is available, not that revenue is nil.